**Labeling a speed edit by the evidence behind it**

A developer lowers effort on a Claude API call and sees the seconds drop, but never runs the project's quality eval. That edit is labeled *quality not checked*, the tag for work that got a timing at most. Once the same edit has both a timing and an eval check, its label becomes *measured*. An idea that is only being put forward, such as an untested suggestion to trim the prompt, goes out as *proposed*. These three labels are the status tags, and each latency change gets one of them.